**Decision guide: when a prospect's file causes trouble**

This guide covers the file-cleaning step of the prospect-intake skill in Anthropic's Claude for Financial Advisors plugin, where a `statement-extract` subagent normally reads each of the prospect's files. The skill tells Claude how to respond in each of these situations.

**The dispatch for a file errors, is refused because the concurrent-subagent limit is reached, or has not come back by the time Claude would otherwise end its turn.** Claude reads that file inline itself. The turn never ends with a file outstanding.

**Claude has to extract by hand.** It follows the same schema the subagents use. For each account it records:
- account type or registration (401(k), IRA, brokerage, etc.), and the custodian or provider if shown
- holdings: ticker or fund name, shares or units, current value, and cost basis if present
- fees visible on the statement
- the statement or export date
- any restrictions noted, such as employer plan in-service withdrawal rules or vesting

**The data has a quality problem.** While normalizing all files and accounts into one consolidated view, Claude flags the problem instead of silently working around it. The named cases are illegible or partial scans, missing cost basis, stale statement dates, and accounts that appear duplicated across files.

**A figure is illegible or absent.** Claude never fabricates it, and marks it "— not shown on file provided".

**The figure is absent, but a meeting-intelligence tool such as Zocks captured it in a prior conversation with the prospect.** Claude uses that fact instead of flagging it as missing, and always labels it as coming from that conversation.